# The `deadlines` Skill as a Clinic's Operational Record

Law school clinics are programs in which law students, supervised by clinical professors, give free legal services to people who cannot afford representation. The legal-clinic plugin in Anthropic's claude-for-legal GitHub repository includes a skill named `deadlines`, invoked as `/deadlines` or `/legal-clinic:deadlines`, which tracks case deadlines and acts as the clinic's central operational record. A student or supervisor turns to it to add a deadline, ask what is due this week, get a deadline report or update a deadline on a case.

The skill gives its own reason for existing: it holds that a missed deadline is a clinic's biggest operational risk. Students handle multiple cases, work part-time and turn over every semester. A date that lives only in one student's head gets dropped at handoff, forgotten during finals week, or missed when that student unexpectedly withdraws from the clinic.

Because the supervising attorney is on the hook when a deadline is missed, the skill is calibrated to those stakes in three ways. Warnings fire early, at configurable thresholds that default to 14, 7, 3 and 1 days before the due date. Overdue items remain visible until someone explicitly resolves them. Handoffs through `/semester-handoff` pull the deadline list forward to the next student.

Two files hold the skill's context:

```
~/.claude/plugins/config/claude-for-legal/legal-clinic/CLAUDE.md
~/.claude/plugins/config/claude-for-legal/legal-clinic/deadlines.yaml
```

The first supplies the clinic's jurisdiction, practice areas, deadline warning days and supervising attorneys. The second is the ledger, where the deadlines themselves are written.